A freelance mobile developer has a video feature in a React Native app that refuses to work, and she is about to spend the afternoon stepping through code. She wants a quick list of basics to rule out first.

The partner-built Zoom plugin in the anthropics/knowledge-work-plugins GitHub repository has one. The plugin is a Claude plugin for planning, building and debugging Zoom integrations, and its React Native Video SDK skill folder contains `RUNBOOK.md`, titled "Video SDK React Native 5-Minute Preflight Runbook". Its instruction is "Use this before deep debugging." It covers the integration surface, credentials, lifecycle order, event handling, cleanup, quick probes and a decision tree.

The file is a recommended operational convention. A skill does not have to include it, and the skill's entrypoint remains `SKILL.md`.